# Repositories and branches in Claude Code cloud scheduled tasks

A Claude Code cloud scheduled task (formerly a routine, in research preview) runs a saved prompt against one or more GitHub repositories. Four rules describe how code gets into a run and how work gets out.

**Access.** Cloning requires GitHub access, which can be granted by either of two methods. Members of Team and Enterprise organizations depend on an Owner, who has to turn on each method first. Creating a task with the `/schedule` CLI command triggers a check on the repository you ran it from, and missing access produces a setup note that says how to grant it.

**Starting point.** Every run clones each added repository. Claude begins on the default branch unless the prompt names something else. One exception applies: when a GitHub pull request event triggers the run and the pull request belongs to the task's first repository, that repository begins at the pull request's head commit.

**Destination.** Claude pushes to a branch whose name starts with `claude/`. A prompt can direct it to a different branch.

**Enforcement.** Because the prompt can change the destination, the limit on where a run can push comes from branch protection rules or rulesets on GitHub. The credentials that GitHub evaluates depend on where the run executes and how it pushes:

| Run | Rules are applied to |
| :- | :- |
| Anthropic-managed infrastructure | The GitHub access you connected |
| Self-hosted, pushing through Anthropic's git proxy | The GitHub access you connected |
| Self-hosted, pushing with git credentials your deployment provides | Those credentials |

In the first two cases, a rule that your connected access is allowed to bypass doesn't block the run's push.